**Q: I want to pin a specific Claude Tag agent in my gateway config, but I don't know its full subject string. Where can I get it when running the sample gateway?**

Read it from the gateway's log. The `claude-tag-wif-gateway-sample` writes every authorization decision as one JSON line that includes the verified subject, the token claim identifying the agent. After the agent makes its first request, its full subject appears there. One condition applies before you use it: copy a subject from the log into your config only if it starts with your organization's Subject prefix, which the **Connect a gateway** dialog in Claude Tag admin settings shows. The token itself is never logged; `gateway/access_log.py` handles this logging.